**Briefing: governance questions after the IRC's Burkina Faso pilot**

**Background.** In Burkina Faso, the International Rescue Committee (IRC) piloted dashboards built with Claude: light HTML files into which a health facility manager drags a local Excel file, with no connectivity needed. The account below comes from Kristy Crabtree, the IRC's Global Lead of Technology for Programs, in an interview with Anthropic.

**How interest spread.** Crabtree reported that two other IRC teams, nutrition and economic recovery, wanted to do what the health pilot had done. Word of mouth alone produced that demand, and she described the work as "trying to scale on its own."

**The new concern.** Success changed what the organization had to plan for. "We have traditionally always been worried about what if something doesn't work out. Now we have to worry about what if something does work," Crabtree said. She expected AI adoption to spread organically. She called that the desired outcome and noted that it also brings up new governance questions.

**The view from the pilot lead.** Banny Attiey, the IRC Regional Measurement Advisor leading the pilot in Burkina Faso, stated the priorities this way: "Now that adoption seems to be moving so quickly, we're focusing on how to better guide its use and ensure its security, reliability, and integrity."

**Where the IRC is responding.** According to Crabtree, the organization is addressing these questions at two levels, centrally and within its local programs.

**Related advice on buy-in.** For other organizations adopting AI, Crabtree recommended a cross-functional team where one can be assembled. Such a group builds something better than one person would alone, she said, and its members buy into the process because they developed their own judgment as part of it.